Now and then, Claude Sonnet 5.5 keeps thinking until its token limit runs out when producing schema-matching JSON through structured outputs at `medium` or `low` effort. The behavior is almost absent from `high` upward. Give `max_tokens` room for the thinking plus the JSON, capped at an acceptable spend for a single try. Valid-looking JSON isn't proof of success: discard and retry any Claude API response whose `stop_reason` is `"max_tokens"`.